**Login-shell proxy variables in Claude Desktop on 3P SSH remote sessions**

The SSH user's login shell, for example a script in `/etc/profile.d`, is one place to name a proxy for a Linux host that runs Claude Code for Claude Desktop on third-party (3P). Claude Desktop 20.3155.0 or later uses the shell's proxy and certificate variables, but only after a first failure: a message fails because Claude Code on the host can't connect, the user sends another, and Claude Code then starts with the variables. They are ignored if Claude Code managed settings on the device or the host set a proxy or certificate variable. Naming the proxy in Claude Code's settings on the host avoids the failed message.